**Q: Someone told me Cresta was using Claude Code internally and that the Agent SDK gave it the same harness for Conductor. True?**

A: That is how Cresta tells it. Renjie Li, Engineering Lead for Cresta Conductor, said: "We used Claude Code internally as a dev tool because it was very effective at the software development aspects of building an agent." He added: "The Claude Agent SDK gave us a way to use that same agentic development harness programmatically." With Conductor, Cresta's agent builder, Li said the team connected that harness to Cresta's conversation intelligence, customer experience (CX) expertise, evaluations, and runtime, aiming "to give users the agent-building experience we wish we'd had from day one."